Before anyone on his team installs a new add-on for their coding agent, Kwame, an IT administrator at a regional newspaper, keeps an inventory of what it brings and where each part runs. A developer has asked for the accessibility toolkit from Deque, so Kwame needs the parts list.

The Axe Accessibility plugin in the Claude marketplace includes five items. One is the Axe MCP Server, which the listing marks as "Runs on your computer," meaning the developer's own machine. The other four are skills, each tied to a type of request:

- `mcp-audit`, for requests like "audit accessibility"
- `mcp-generate-instructions`, for requests like "generate accessibility instructions"
- `mcp-setup`, for requests like "set up Axe MCP"
- `mcp-usage`, for accessibility tasks whenever the server's `analyze` and `remediate` tools are available

Kwame can record one locally running server and four skills.